One of the three values that mark Anthropic's expected errors in AWS CloudTrail can be set by any caller, so it can't stand alone in a filter. The errors come from checks on a customer-managed encryption key (CMEK) on Claude Platform and Claude Enterprise, and filtering them out requires matches on `userIdentity.accountId` and `resources.ARN` as well. The value that needs this support is `Y21lay12YWxpZGF0aW9u`, carried in the field `requestParameters.encryptionContext.associatedData`.